**Inference providers other than the Claude API: terms at a glance**

An inference provider answers the model calls of a self-hosted Claude Managed Agents server, and it determines the terms for them.

| Provider | Terms that apply |
| --- | --- |
| Amazon Bedrock, or Claude Models on Google Cloud (Google managed) | Your agreement with that cloud provider, including its data retention terms |
| Microsoft Foundry, under both hosting options | Anthropic's data use terms for the calls, plus Microsoft's terms for your use of Foundry |
| Model gateway | The terms of the provider that the gateway sends calls to |

Models with their own data retention requirement keep it wherever they're offered.